The Meeting SDK Android reference in the Zoom plugin for Claude (anthropics/knowledge-work-plugins) compares the two interface approaches in the Zoom Meeting SDK for Android by how likely they are to break on an upgrade. It rates custom UI flows as having a "higher break risk vs default UI". For that reason, it advises validating custom UI flows after each SDK update.